Before reverting, the lead developer of a catering-quote platform wants a list of anything new that her team adopted and that won't survive the trip back. They run self-hosted Claude Managed Agents 0.20.0. Five features need attention while 0.20.0 is still running, ahead of redeploying the older release:

- **Advisors:** remove the session advisor from each agent.
- **Long Claude Haiku 4.5 sessions:** finish needed tasks, if returning to 0.16.x or earlier.
- **The `multiagent_20261001` type:** change it to `coordinator`, or remove `multiagent` from an agent without subagents.
- **Async tools:** let those sessions finish, then archive them.
- **Files API:** once agents stop getting work and sessions finish, download outputs, then stop sending the `self-hosted-files-2026-12-09` beta.

Her nightly menu-pricing job is a scheduled deployment. It can stay as it is, though it won't run until the next upgrade.